Citations is a stable feature of the Claude API that ties Claude's answers to source documents you include in a request. When Claude makes a claim drawn from those documents, the response carries the exact passages that back it up. A developer can use those passages to check whether an answer is supported, and an application can display them so that its users see where each statement came from.